**Q: Why does Anthropic think the stakes of adopting AI are so high in life sciences?**

Two things depend on getting it right: patient safety and scientific integrity. Anthropic's Enterprise AI Transformation Guide for Life Sciences says that, for this reason, the stakes are higher in life sciences than almost anywhere else. The guide offers this as part of its explanation for the gap between companies' appetite for AI and their readiness to adopt it. It draws that gap from Deloitte's 2026 State of AI in the Life Sciences and Healthcare Industry report, in which 72 percent of companies planned to deploy agentic AI within two years but 34 percent felt highly prepared.